Marisol runs a bakery and places the same supplier order every week. She would like Claude to take the routine over, but she has quit setup processes before when they turned into page after page of questions.

Anthropic's Small Business plugin, kept in the GitHub repository anthropics/knowledge-work-plugins, addresses this in its `build-agent` skill, which turns an owner's task into a new skill. That skill includes a reference file, `reference/capture.md`, titled "Capturing the Task". The file guides Claude in learning how a task is done so that it can be built. Its stated goal is "a complete picture without an interrogation", on the reasoning that owners abandon the process halfway through if it feels like filling in a form. For Marisol, that means Claude is told to ask three to five questions at most and then show her a draft.